A data analyst at a nonprofit built a screen of marketing numbers that looks impressive, yet the director keeps asking whether any figure on it is good or bad.

The dashboard design principles in the performance-report skill, part of Anthropic's marketing plugin in the anthropics/knowledge-work-plugins repository, address what to show and how to arrange it. A dashboard should lead with the metrics that map to business objectives, and vanity metrics should not take that place. It should show trends over time instead of only point-in-time snapshots. It should include comparison context, meaning the prior period, the target and a benchmark. Metrics should be grouped by funnel stage or by business question.

The comparison context answers the director directly: placed beside last period's value, the target and a benchmark, each number can be judged.